**Stopping your own Claude Code sessions from publishing pages**

Even if your organization allows Claude Code to publish artifacts (interactive pages on claude.ai), you can opt your sessions out in any of four places. A permission rule does it when `Artifact` is listed in `permissions.deny`. An environment variable does it:

```text
CLAUDE_CODE_DISABLE_ARTIFACT=1
```

The `/config` menu has an **Artifacts** row, and switching it off saves a value to your user settings. You can also put that value in a settings file yourself. It is `"enableArtifact": false`, and the deprecated `"disableArtifact": true` still has the same effect.